Keiko's company sells a meeting-notes product built on Claude and has Legacy ZDR (zero data retention). She has confirmed which customers are eligible for ZDR on Covered Models and created a workspace called "All other customers" for the rest. That new workspace follows the organization's ZDR setting, so she can't yet send it Covered Model requests for ineligible customers.

The workspace needs 30-day retention turned on in the Claude Console. Signed in as an organization Admin or Owner, Keiko does the following:

1. She selects the "All other customers" workspace from the dropdown.
2. She selects "Standard data retention (30-day retention)."
3. She clicks "Save."
4. She accepts the terms in the confirmation dialog.

Before sending customer traffic, she confirms on the Data retention page that this workspace has 30-day retention.